A per-user login limit on an SSH host has to allow several simultaneous sign-ins for each Windows device that runs Claude Desktop remote sessions there. Count a minimum of two for every connect or reconnect, one extra per terminal, and at least one more each time when the host is a Windows machine. They remain open at the same time. This sign-in pattern belongs to connections made with the OpenSSH client.